**Q: Does the `/brand-review` skill force the Oxford comma on everyone?**

No. Anthropic's brand-review skill, in the Marketing plugin, lists the Oxford comma as a yes-or-no choice that a style guide should document and enforce consistently. It presents eight other grammar and mechanics rules the same way:

- Headings use sentence case or title case.
- Contractions are used or avoided.
- Em dashes take spaces or no spaces.
- Numbers 1-9 are spelled out with numerals for 10+, or numerals are always used.
- Percentages use "%" or "percent".
- Dates follow a chosen format, such as Month DD, YYYY or DD/MM/YYYY.
- Times are 12-hour or 24-hour.
- List fragments end with periods or without them.